A legal operations manager wants to know where Claude finds his company's background when it plans an overseas hire, and why the heading on a colleague's document might differ from his own. Both answers lie in one configuration file. The `international-expansion` skill in the employment-legal plugin of Anthropic's claude-for-legal repository tells Claude to read:

```
~/.claude/plugins/config/claude-for-legal/employment-legal/CLAUDE.md
```

From that file Claude is to load the jurisdictional footprint (the states and countries where the company has employees), the escalation table and any existing expansion notes. The skill also tells Claude to prepend the work-product header found in the file's `## Outputs` section. That header differs by user role, and the skill points to `## Who's using this` for the role.